**Q: Where exactly does the validation happen between Claude's tool call and my function running?**

In the Claude Cookbook Pydantic tool use recipe (April 12, 2024, Python), it happens inside `process_tool_call`. The function first builds the Pydantic models `Note` and `Author` from the input Claude supplied, which validates it, and only then runs the tool:

```python
def process_tool_call(tool_name, tool_input):
    if tool_name == "save_note":
        note = Note(
            note=tool_input["note"],
            author=Author(name=tool_input["author"]["name"], email=tool_input["author"]["email"]),
            priority=tool_input.get("priority", 3),
            is_public=tool_input.get("is_public", False),
        )
        save_note(note.note, note.author.model_dump(), note.priority, note.is_public)
        return SaveNoteResponse(success=True, message="Note saved successfully!")
```

The optional fields are read with `.get`, falling back to priority 3 and `is_public` False when they are absent. The author is passed through `model_dump()` because `save_note` takes it as a dict. The return value is `SaveNoteResponse`, a Pydantic model holding a success flag and a message.